# Code review: a Claude Code hook that shortens test runs

A colleague submitted a PreToolUse hook, meaning a hook that fires before a tool call, to keep test output in Claude Code short. The settings.json entry:

```json
{"hooks": {"PreToolUse": [{"matcher": "Bash", "hooks": [{"type": "command", "command": "~/.claude/hooks/filter-test-output.sh"}]}]}}
```

The Bash script it calls:

```bash
#!/bin/bash
input=$(cat)
cmd=$(echo "$input" | jq -r '.tool_input.command')

# If running tests, keep only the last 100 lines
pattern='^(npm test|pytest|go test)( [^;&|<>`$#\\[:cntrl:]]*)?$'
if [[ "$cmd" =~ $pattern ]]; then
  filtered_cmd="$cmd 2>&1 | tail -n 100"
  echo "$input" | jq --arg filtered "$filtered_cmd" \
    '{hookSpecificOutput: {hookEventName: "PreToolUse", updatedInput: (.tool_input + {command: $filtered})}}'
else
  echo "{}"
fi
```

**Registration.** With `"matcher": "Bash"`, the script runs before every Bash tool call, not only before tests. The `else` branch handles the non-test calls by printing `{}`.

**Logic.** `input=$(cat)` reads the hook input, and `jq` pulls out `.tool_input.command`. For `npm test`, `pytest`, or `go test`, the script appends `2>&1 | tail -n 100` and returns the new command through `updatedInput`, merged into the original `.tool_input`. Only the last 100 lines of output are kept.

**Missing setup notes.** The change should tell users that `jq` must be installed, that the folder is created with `mkdir -p ~/.claude/hooks`, and that the script needs `chmod +x ~/.claude/hooks/filter-test-output.sh`.

**Evidence requested before approval.** Please show the hook appearing under PreToolUse in `/hooks`. Alternatively, launch with `claude --debug-file ./claude-debug.txt`, ask Claude to run `npm test`, and attach the `modified tool input keys` line from that log. The line is present when the hook rewrites the command, and it lists `command` along with the other Bash input fields.